**Four roles a service account can be switched to**

Four roles are available when changing what a service account is within a workspace through the Claude API: admin, developer, restricted developer and user. Written as request values, they are `"workspace_admin"`, `"workspace_developer"`, `"workspace_restricted_developer"` and `"workspace_user"`. One of these strings goes into the `workspace_role` field of an Update Service Account Workspace Member request. For example, this body selects the restricted developer role:

```json
{
  "workspace_role": "workspace_restricted_developer"
}
```